**Is the "A" in `PN-10047-A` a revision?**

A trailing letter in an item ID counts as a revision only if the plant's profile says so, because skills in the Claude for Manufacturing plugin are told not to work out a suffix pattern for themselves. A plant might keep revisions in a named ERP field such as `custitem_revision`, or only on the drawing. The `onboarding` skill records which case applies, and the example entry for the suffix case reads:

```markdown
- **Part revision:** item-ID suffix, letter after the last hyphen
```

Both `quote-build` and the revision hard stop of `supplier-quote-request` depend on this line.